An operations director at a mid-sized pharmaceutical company has been asked which departments might get value from a single regulatory research tool. The strategy group, the clinical team, the business development analysts and the medical writers all have different jobs, and she wants to know whether one tool touches each of them.

According to its Claude Marketplace listing, the Rhizome AI plugin is used by customers for four kinds of work: building regulatory strategies, understanding clinical expectations, keeping an eye on competitive intelligence, and writing and reviewing HA-facing documents, meaning documents meant for health authorities. Those four uses line up with her four groups in order. The listing presents Rhizome as researching across more than 130 indexed health authority databases, and the plugin is added to Claude from its listing page on claude.com.